The maintainer of an open-source project hands over a stubborn bug, sees an outline of steps appear, and worries that every step will be followed no matter what turns up. Lydia Hallie's July 7, 2026 article on Claude Code addresses this. At higher effort levels (effort being the setting for how much work Claude does on a request), Claude often starts by creating a plan, and the effort level influences that plan's depth and breadth. The plan is not frozen in place, however. As Claude receives results from its actions, it updates the progress made and how certain it is of the accumulated result. If step 1 of a three-hypothesis debugging plan finds the bug, Claude will typically say that the remaining checks aren't needed and skip ahead.